`client.beta.organization.rbac_groups.members.add` in the Python SDK adds a Claude Enterprise member to a group. It takes the group ID and a `user_id`, and returns an object with `user_id` and `rbac_group_id`. For incidents, pre-provision an incident-responders group whose custom role grants the broader access that responders need, then use this method to add the member for the duration of the incident.

```python
client = anthropic.Anthropic()

member = client.beta.organization.rbac_groups.members.add(
    "rbac_group_01UvWxYzAbCdEfGhIjKlMn", user_id="user_01AbCdEfGh"
)

print(f"user_id: {member.user_id}")
print(f"rbac_group_id: {member.rbac_group_id}")
```